A software architect is sketching an assistant with three jobs: holding a conversation, watching for trouble and grading its own quality. She asks whether one model has to do everything. Wondr Health's AI coach Wonda, built with the engineering firm Blank Metal, split these jobs among three Claude models. Claude Opus 4.5 was given the coaching agent's reasoning. Claude Sonnet was assigned to detect escalation scenarios in the safety subagent, a parallel agent that monitors every conversation turn and escalates to human coaches. Claude Haiku was set up to run the automated evaluations as an LLM judge, meaning a language model that scores the output. All three were accessed through Amazon Bedrock, according to Anthropic's case study on Wondr Health.